A team may want Anthropic to operate the Claude API while sign-in, permissions and charges stay with Google Cloud. That means Google credentials for authentication, Google Cloud IAM for deciding who has access, and Google Cloud Marketplace for billing, all tied to a Google Cloud project. The offering that combines these is named Claude Models on Google Cloud (Anthropic managed).